**Listing telemetry destination workspaces from Claude Platform on AWS**

*We use Claude Platform on AWS. I figured I'd copy the api.anthropic.com example with its bearer token to list a telemetry destination's workspaces. Is it the same call?*

The path is the same, but the host and authentication differ. On Claude Platform on AWS, List Telemetry Destination Workspaces goes to a regional `aws-external-anthropic` host, and the request is signed with AWS Signature Version 4 (SigV4):

```bash
curl https://aws-external-anthropic.$AWS_REGION.api.aws/v1/organizations/telemetry_destinations/$DESTINATION_ID/workspaces \
    -H 'anthropic-version: 2026-10-21' \
    --aws-sigv4 "aws:amz:$AWS_REGION:aws-external-anthropic" \
    --user "$AWS_ACCESS_KEY_ID:$AWS_SECRET_ACCESS_KEY" \
    -H "x-amz-security-token: $AWS_SESSION_TOKEN" \
    -H "anthropic-workspace-id: $ANTHROPIC_AWS_WORKSPACE_ID"
```

The AWS access key pair goes in `--user`, the session token in `x-amz-security-token`, and a workspace ID in `anthropic-workspace-id`. `$AWS_REGION` appears in both the hostname and the signing string. `$DESTINATION_ID` is the destination's `tdst_...` ID.